An MCP tunnel connects a privately hosted MCP (Model Context Protocol) server to Claude without the organization opening inbound ports. It is an option on Enterprise plans and serves as an alternative to allowlisting Anthropic's IP addresses in a firewall when setting up a custom connector. HIPAA-ready organizations can't use MCP tunnels. To get access, an organization contacts its Anthropic account team.